Sending only the new messages on each turn became an option on the Messages API on November 2, 2026, because the API could hold the conversation on the server. Agent loops and long conversations gained a lower time to first token and smaller requests. The stored conversation expired once 5 minutes had passed since its last request, and deletion followed within 1 hour of its last use. The beta feature is message threads, enabled with the `message-threads-2026-08-12` beta header.